A delay after changing program access for a cloud account used with Claude is possible, since a change can take some time to reach the account. A request for billing details can also come before the change. Both apply when an approved organization turns on Cyber Verification Program access levels, which is done for every linked AWS account or Google Cloud project. Organizations with Enterprise Frontier Safeguards (EFS) should first read how the program works with EFS, because the steps differ on some platforms. The controls sit on the program's Verification Portal page under **Access on linked accounts**.